A developer inherits a warehouse inventory bot whose config file holds a different dated tool name for each Claude model. The previous owner believed every model needed its own matching release of the sandbox that runs scripts, and nobody dares simplify the mapping.

No such pairing is needed for acceptance. The Claude API code execution tool has three current versions, and every supported model accepts all three. Each builds on the one before:

1. `code_execution_20250825`
2. `code_execution_20260120`
3. `code_execution_20260521`

The version goes in the `type` field of the tool definition, as in this Python entry:

```python
tools=[{"type": "code_execution_20260521", "name": "code_execution"}]
```

She can pick one version by the features the bot needs and use it across supported models. Acceptance does not guarantee identical features, though. On Claude Haiku 4.5, the two newer versions behave like `code_execution_20250825`.